**How many clients a host needs for three MCP servers**

Suppose a host application uses three Model Context Protocol (MCP) servers: one for files and Git, one for a database, and one for external APIs. It runs three separate instances of the component that connects to servers, since each instance is paired with a single server. That component carries messages bidirectionally, handles subscriptions and notifications, and keeps security boundaries between servers intact. Specification version `2026-07-28` calls it the client, and the host is what creates it.